A conference organizer is planning a backstage assistant that answers speaker-schedule questions from tools on a private network. The event lasts three days, and the project lead asks what guarantees come with the link to Claude.

MCP tunnels on Claude Platform connect a workspace to private Model Context Protocol (MCP) servers, which suits the goal, but the terms matter for planning. The feature is a research preview on the Claude API and is provided "as-is":

- Anthropic makes no uptime, support or continuity commitment.
- Anthropic may modify or discontinue MCP tunnels at any time.
- The underlying transport depends on a third-party network provider, Cloudflare, which makes no availability commitment for it.

Access is requested at https://claude.com/form/mcp-tunnels. The lead submits the form and keeps the printed schedules as the fallback for the event.